**A permission prompt that vanished when the connection dropped**

Sofia maintains a field-service app whose agent runs on the Claude Agent SDK for TypeScript over an unreliable link. Sometimes the connection drops while the agent is waiting for a technician to approve an action. After reconnecting, the app shows no question, and her workaround is to discard the session and start again.

Version 0.3.195 added `Query.reinitialize()` for this situation. The method re-sends the initialize control request and redelivers pending permission and dialog prompts after a transport gap, which is a break in the connection that carries the session's messages.

In her reconnect handler, Sofia calls the method on the existing `Query` object:

```ts
// q is the session's Query object
q.reinitialize();
```

The prompts that were still pending are delivered again, and the technician can answer them.